An incognito chat in Claude, a temporary conversation that isn't saved to chat history or memory, is started from a new chat outside of a project. A ghost icon appears in the upper right corner of the screen, and clicking it enables incognito mode. The interface confirms the change in two ways: it shows a black border, and it places an "Incognito chat" label in the upper left corner. The user can then begin the conversation with Claude.